**Pointing Claude Code at a project on your computer**

Running Claude Code against a directory on your own machine takes two choices: where the session runs and which folder it works in. The folder comes from **Open folder…** in the project folder control. Before that, set the location by choosing the top entry under **Local** in the neighboring control, the environment selector, which comes first in the row beneath the prompt box of the Claude desktop app's Code tab. If you see the environment above the prompt box in a new session, your app is on the earlier layout.